Billable code execution is an exception in Claude Platform Linked billing (beta): a request that uses it can't bill a linked customer. Such a request therefore doesn't belong on the customer's OAuth access token, the credential that bills only that customer. Send it as your operator service account, the same way you send every request that you pay for and every request to an endpoint that the customer's token doesn't cover.